**`low` and `medium` effort keep Claude Sonnet 5 within the request**

`low` and `medium` are effort levels at which Claude Sonnet 5 limits its work to what was asked and does not go beyond the request. The model respects the effort parameter, which tunes intelligence against token spend, strictly, and most noticeably at the low end. Latency and cost benefit from this scoping. The drawback is some risk of under-thinking when a moderately complex task runs at `low`.